A tenant-newsletter generator for an apartment manager has its cluster token mounted, and the developer is unsure whether to give the Python SDK the folder or the file. For Claude API Workload Identity Federation (WIF) on Kubernetes, `ANTHROPIC_IDENTITY_TOKEN_FILE` names the file: the mount path plus the projection's `path`. With `path: token`, the container looks like this:

```yaml
env:
  - name: ANTHROPIC_IDENTITY_TOKEN_FILE
    value: /var/run/secrets/anthropic.com/token
volumeMounts:
  - name: anthropic-token
    mountPath: /var/run/secrets/anthropic.com
    readOnly: true
```

Four more variables accompany it: `ANTHROPIC_FEDERATION_RULE_ID` (`fdrl_...`), `ANTHROPIC_ORGANIZATION_ID` (a UUID), `ANTHROPIC_SERVICE_ACCOUNT_ID` (`svac_...`) and `ANTHROPIC_WORKSPACE_ID` (`wrkspc_...`). The workspace variable becomes mandatory when the federation rule covers multiple workspaces. The Python client `anthropic.Anthropic()` reads these values from the pod's environment.